**`deniedPluginMcpServers` with an unreadable value**

`deniedPluginMcpServers`, a Claude Desktop on 3P configuration key, normally becomes a `deniedMcpServers` list with the administrator's entries in the managed policy for Code sessions. A malformed value changes that. When the value is not a list, or when it holds an entry that the app can't read, Claude Desktop sets a `deniedMcpServers` list whose one entry is `*`. That pattern matches every URL.